**Adding the creator's email to commit trailers**

A wrapper script that wants to label work with the session creator's address, such as in a commit trailer, has a ready-made value and doesn't need to decode anything. In Claude Code self-hosted environments (public beta, Team and Enterprise plans), wrappers run inside the session and are given the email already pulled from the session token. Nothing has verified the token's signature for this value, so it must not drive authentication or authorization. The variable is `CCR_SESSION_ACCOUNT_EMAIL`.